A researcher sees a new model suddenly pass tests that every earlier model failed, and her first thought is that the grader is broken. Balyasny Asset Management faced the same doubt. Chief AI Officer Charlie Flanagan said, in an Anthropic interview published September 17, 2026, that the firm had a set of economics problems no model had ever completed successfully until Claude Fable 5. Because the result was a material step change versus every model the firm had tested, it was first treated as a potential evaluation issue. The firm then took three steps: it reran the evaluation, independently checked the task and scoring logic, and reviewed the result with Anthropic. Only afterward did it conclude that the improvement was real. Flanagan called it "a wow moment."